The Claude in Chrome settings page, at `claude.ai/admin-settings/browser-extension`, is where an admin of a Team or Enterprise organization turns the Claude in Chrome extension on or off for the organization. The address doesn't lead to the same screen for everyone. One layout opens **Organization settings > Claude in Chrome**, and another opens **Browser access** inside **Organization settings > Capabilities**. The admin changes the setting on whichever screen appears.